**Is there anything in the Claude marketplace for looking up Franklin Templeton funds? I'd like to pull fund details and read their research without leaving Claude.**

Yes. The Claude marketplace lists a plugin called Franklin Templeton Funds and Insights. Its listing says it lets you explore three kinds of public material: Franklin Templeton fund information, links to fund documents, and the firm's published investment insights. In practice you can ask about a particular fund or product, ask which documents are available for it, or search recent investment research. The material it reaches is public. The content it returns is informational and is not personalized investment advice.